Each week a marketing manager juggles information scattered across several teams and apps, repeats the same manual steps, and watches company priorities shift under her. She asks what an AI layer in her project software would actually do about any of that. Anthropic's customer story on Asana lists three things customers can do with Asana AI, the Claude-powered offering from the work management platform Asana. First, they can get AI-driven insights across teams and tools so they focus on the work that matters most. Second, they can automate tasks and orchestrate complex workflows at scale. Third, they can use AI that adjusts to their company's changing needs and goals. Those three capabilities line up with her scattered information, her repetitive steps and her moving priorities.